# How tool use works in the Claude API

Tool use lets Claude call on functions that belong to a developer's application. The work is divided between the two sides. Claude indicates which function it wants and with which inputs, and the developer's own code executes the actual function.

Claude learns what is available from the `tools` parameter of the request. In Python, a developer adds `tools` to the `client.messages.create()` call and supplies a list of JSON schemas, each describing a function that Claude can call.

## The five steps

1. The application sends the user message to Claude together with the tool schema.
2. An assistant message comes back, containing a text block and a tool use block.
3. The application extracts the tool information and executes the actual function.
4. The tool result goes back to Claude, along with the complete conversation history.
5. Claude's final response arrives.

## What the tool use block provides

Step 3 depends on the tool use block (also written ToolUse block), the part of the reply that is aimed at code. It includes four things:

| Part | Content |
|---|---|
| ID | An identifier for tracking the tool call |
| Name | The function to call, such as "get_current_datetime" |
| Input | The parameters, formatted as a dictionary |
| Type | The designation "tool_use" |

Suppose a user asks for the exact time and the reply contains a block that names "get_current_datetime". The application reads that name and the input dictionary, runs its own function, and returns the result in step 4. Each step calls for careful handling of the message structure, so that Claude has the full context it needs for an accurate response.